# Decision guide: moving users to a new model in Claude Desktop on 3P

Administrators of Claude Desktop on 3P (third-party) have three ways to steer users toward a model. In all of them, the default model is the first entry of the model list, `inferenceModels`.

**You want a one-time nudge.** Leave `alwaysStartWithDefaultModel` off and put the new model first in `inferenceModels`. Users normally keep their last choice, but a new first entry replaces their picks the next time they open Claude, after which they can choose again. Some picks survive the change:

* If the new first model belongs to the same family as the earlier one, such as a newer Claude Sonnet, picks from other families stay.
* In Code, each folder holds on to the model last picked there.
* A pick can also stay when the two names differ in more than the model, for example in an `eu.` part.

**You want the same starting point every time.** Turn on `alwaysStartWithDefaultModel` ("Always start with the default model"), a boolean available since version 2.110.0. Every new conversation or task then begins on the default model and default effort, whatever the user chose last. This is not a lock, because users may still switch model and effort once started.

**You want the old model gone.** Add it to `deniedModels` ("Disabled models"), a string array available since version 20.10192.0.

```json
{ "deniedModels": ["claude-opus-5-5"] }
```

A denied model is off even if `inferenceModels` still lists it. The key blocks only what it matches, so all other models, new ones included, remain available. It has no effect on the Microsoft 365 add-in, on Claude Code in a terminal, or on sub-agents where an SSH host starts Claude Code through its own launcher.